**Requirements: a client that deletes claude.ai projects**

Scope: software that calls Delete project in the Compliance API (Claude Enterprise only) on projects in the new projects experience, using a Compliance Access Key with `delete:compliance_user_data`.

**R1. Ordered evaluation.** After any call that does not return 200, the client checks R2, R3 and R4 in that order and acts on the first rule that applies. Later rules are then ignored.

**R2. Stop header.** If the response includes `x-should-retry: false`, the client does not send the call again. This check precedes any look at the status code, so a 5xx or a 429 that carries the header is final.

**R3. Timeouts and server errors.** If the call timed out or returned a 5xx status, the client repeats it with backoff, meaning a growing pause between attempts.

**R4. Status 429.** The client waits no less than the number of seconds in `retry-after` before repeating the call. That value is a floor, and a longer wait is acceptable. If the next response is also a 429, the client backs off.

**R5. Confirmation.** A 200 means the project is gone. If the last call did not return 200, the client calls Get project details with a key that has the read scope and covers the project's organization. Receiving the project means it is not deleted yet.

**R6. Reporting.** On success the client reports "project deleted" and never "all related content deleted". Some remote sessions, sessions that predate an upgrade from a classic project, some scheduled tasks, files that users uploaded and some chats can survive a successful call. Artifacts that the sessions published, and files that they left on users' computers or self-hosted runners, do survive.